A federation rule, an organization and, optionally, a workspace are what `setup init` reads from the environment besides its identity token when provisioning an MCP tunnel on Claude Platform (research preview). No service account ID is on that list, since the setup component works it out from the rule, so `ANTHROPIC_SERVICE_ACCOUNT_ID` can stay unset. The Workload Identity Federation variables in question are `ANTHROPIC_FEDERATION_RULE_ID`, `ANTHROPIC_ORGANIZATION_ID` and, if wanted, `ANTHROPIC_WORKSPACE_ID`.